Suppose a Model Context Protocol (MCP) server honors an access token that was really issued for some other resource. That behavior opens a path for an attacker, who can get unauthorized access or compromise the server in another way. The MCP authorization specification, version 2026-07-28, covers this risk and the requirements that counter it under the name access token privilege restriction.